To see an aggregated total of Claude Consumption Units (CCUs), the unit in which marketplace-billed Claude usage is invoiced, open the cloud provider's cost tool. That tool is Azure Cost Management for Claude in Microsoft Foundry and AWS Cost Explorer for Claude Platform on AWS. AWS customers who want spending broken down in real time can go through the AWS Console to reach the Claude Console, which supplies that breakdown for Claude Platform on AWS.